**Q: Who signs off before an NCR from Claude for Manufacturing counts as final?**

A quality owner does. This is the first of two approval gates in the `ncr-writeup` skill, which writes nonconformance reports (NCRs). Before the NCR is final, the quality owner confirms four things: the finding, the cited requirement, the suspect scope (how many parts are suspect) and the containment plan.

The NCR records where it stands in a field named `approval_state`. Another skill in the plugin, `root-cause-capa`, blocks anything customer-facing until that field reads `approved`. The skill describes both of its gates as more than formalities: "Two gates, and neither is a formality."